**Q: Why does the EFS checklist want a "path" picked before we've configured anything?**

The path settles who holds the encryption key and the storage bucket, and two later steps are shaped by that answer. In the setup for offering Enterprise Frontier Safeguards (EFS) to customers on Claude Platform, step 3 connects your bucket and step 4 creates the workspace that has EFS on. How you carry out each one depends on who holds the key and bucket, which makes the choice a prerequisite. It can also remove work: when every one of your customers holds their own key and bucket, you skip steps 3 and 4 entirely. The skip applies only if that is true of all customers.